`parsed_output`, `Parsed()`, `.text()` and `parsedOutput()` are the accessors through which four Claude SDKs return a parsed structured output, meaning Claude's schema-following JSON converted into your type. TypeScript uses `response.parsed_output`. C# calls `block.Parsed()` on content blocks. Java calls `.text()` on a text block. PHP uses `$message->parsedOutput()`, which gives `null` or an error array when parsing fails. The Go SDK, in beta, unmarshals into the struct variable whose pointer you passed as `Schema`.